**A conversation at the whiteboard about finding Claude Fable 5.1 pages**

"I have the string `claude-fable-5-1` in my config," Jonas said, "and a colleague asked whether I understand aliases and pinned snapshots. I don't."

Mei wrote an address on the board: https://platform.claude.com/docs/en/about-claude/models/model-ids-and-versions. "That page is called 'Model IDs and versioning.' It explains model IDs, aliases, and pinned snapshots, all three."

"How do you remember where it is?"

"By its neighbors. On platform.claude.com, the path `/docs/en/about-claude/` holds three pages I keep returning to. Pricing tells you the cost. 'Model IDs and versioning' tells you how IDs work. 'Model deprecations' tells you lifecycle status and retirement commitments, which matters here because Claude Fable 5.1 is a legacy model."

Jonas then asked about the prompt that Claude Fable 5.1 uses on claude.ai. "Is that under `about-claude` as well?"

"No, it is under `release-notes`." She added a second line: https://platform.claude.com/docs/en/release-notes/system-prompts/claude-fable-5-1. "There you can read the system prompt the model runs with on claude.ai and in the Claude apps."

"I searched for that yesterday and landed on www.anthropic.com."

"Then you found the system card, which is a different document with a similar name," Mei said. "The card contains safety evaluations and deployment decisions, and it covers Claude Mythos 5.1 along with Claude Fable 5.1. Check the host: platform.claude.com has the system prompt page, and www.anthropic.com has the system card."